**Confirmation in a scripted session: what is held**

Confirmation, in a Claude Managed Agents (beta) session with async tools, holds exactly one call from a script. That call doesn't start until you allow it, and the only code that must wait is code that needs its result. Three things can carry on in the meantime: the agent, the agent's other scripts, and the other calls in the same script. The server can delay a call, so they won't always proceed at once. Custom tools differ in who does the holding: your client keeps the call back until you allow it.